Enterprise Search is a plugin kept in Anthropic's knowledge-work-plugins repository on GitHub. It is designed primarily for Cowork, Anthropic's agentic desktop application, though it also works in Claude Code. The plugin searches across all of a company's tools in one place, covering email, chat, documents and wikis, so the person asking does not have to switch between apps to find an answer.